An ebook-conversion agent sets `BOOK_DIR` once and moves into that folder. Most later commands find their files, but now and then a cover lands in the wrong place, and short commands sometimes sit idle behind a long conversion.

Both symptoms trace to `bash` in a Claude Managed Agents cloud environment with async tools. All the scripts of a thread share that thread's shell, so a call can wait for the running one to end.

The shared shell also explains why the setup often works: the working directory and environment variables can carry over from one call to the next, even across scripts. The shell can restart at any time, though, so don't rely on them. Have each call set what it needs:

```bash
cd /books/atlas && BOOK_DIR=/books/atlas ./convert.sh
```